A backend developer files a ticket with her administrator. The company rolled out its negotiated rates to Claude Code last week, yet the list she uses to switch models still shows the public price per million tokens. She suspects the rollout failed on her machine.

Nothing is broken. The `modelPricing` managed setting (Claude Code v2.1.242 or later) makes the cost figures in `/usage`, the status line, and OpenTelemetry follow an organization's contracted rates. The per-million-token prices in the `/model` picker are an exception and remain at list price while the setting is in effect.

To verify the rollout, she runs `/usage` and looks for `at your organization's configured rates` on the `Estimated cost` line. The administrator adds one caution in his reply: even with `modelPricing` active, the cost figures Claude Code reports are estimates.